Before moving a Zoom SDK to a new version, a developer needs to know which release is newest and when it came out, what breaks or is deprecated, what has been added or improved, and which bugs and security issues were patched. All of that appears in Zoom's official changelog. For this reason the SDK Upgrade Guide in the partner-built Zoom plugin for Claude (knowledge-work-plugins repository) instructs readers to consult https://developers.zoom.us/changelog/ ahead of every upgrade, without exception.